A contract expires in six weeks, and the customer success manager who owns it has heard little from her main contact lately. She needs to know what to check and what to bring to the next conversation.

The Renewal/Retention entry in the call-types guide, part of the Common Room plugin's call-prep skill, states the goal as "Secure renewal; address any risk."

To find the risk, the guide advises checking three things: the engagement trend, open support tickets and champion status. To justify the renewal, it advises quantifying the value delivered, using usage stats and outcomes. If the checks turn up risk signals, she should address them directly and proactively, and have a retention offer ready if needed. The Common Room plugin is a partner-built plugin in Anthropic's knowledge-work-plugins GitHub repository.